**Q: I like the `ant` CLI for quick terminal tests. Which flag points it at Claude Models on Google Cloud (Google managed)?**

You won't be able to do that, because the `ant` CLI has no support for Claude Models on Google Cloud (Google managed).

To test from a terminal, use cURL against the Agent Platform endpoint URL. Log in with `gcloud auth login` or `gcloud init`, then get a token from `gcloud auth print-access-token`. The other route is a short script with an Anthropic client SDK, which supports this offering in Python, TypeScript, C#, Go, Java, PHP, Ruby and Rust. In Python, the client is `AnthropicVertex`.